**Is the `gke` block in the values file optional? I'd like to keep the config short.**

Only for one kind of GKE cluster. When you install the `cma-sandboxes` Helm chart for self-hosted Claude Managed Agents (beta), the cluster's DNS setup decides whether the values file needs the top-level `gke` setting. A cluster on kube-dns without NodeLocal DNSCache can omit it. Autopilot clusters need it, and new Standard clusters need it by default.

The omission is easy to miss. On a new Standard cluster with the default setup, the install succeeds without the setting, but the sandboxes can't resolve hostnames. A clean install therefore doesn't prove that you could skip it.